**Skill previews and skill editing in Claude**

Skill previews, which Anthropic described as new on December 18, 2025, display the full contents of a Claude skill. A skill is a repeatable workflow taught to Claude, and the preview lets a user understand exactly what it does before enabling it. Alongside previews, Anthropic said that Claude can help users edit skills that already exist.